**Q: Our architect keeps saying we should "assume breach." It sounds a bit defeatist to me. What does it ask us to do in practice?**

"Assume breach" is a Zero Trust design principle: you build systems expecting that compromise will occur. Anthropic's guide on Zero Trust for AI agents explains that the focus moves from preventing intrusion to limiting how much damage an attacker can cause. In practice the principle calls for three things. You segment by identity, you implement fine-grained access controls, and you make sure that compromising one system doesn't grant access to others.